# Decision guide: where to look when an MCP tunnel misbehaves

For MCP tunnels on Claude Platform (research preview), the place to look depends on how far things got. The stack has a setup component, cloudflared (the outbound connector) and a proxy in front of the upstream MCP server.

**Did setup authenticate?** The setup component, a Helm Job or the Compose `setup` service, trades an OIDC JWT through your federation rule to reach the Tunnels API. When that trade is refused, check the Workload Identity Federation failure modes: subject, audience, issuer, JWKS and lifetime. When the trade works but a `403` follows, look at authorization: include `workspace:manage_tunnels` in the rule's scope and add the rule's service account to the tunnel's workspace.

**Is the tunnel in the agent MCP server picker?** A tunnel with no active certificate is not listed, and neither is one from another workspace. Register a CA certificate, or start the session in the workspace where the tunnel was created.

**Does the proxy stay up?** An exit with `open /data/tls.key: permission denied` comes from a `0600` key that the non-root container cannot read. Run `chmod 644 data/tls.key`.

**Do requests fail?** Examine three layers in order: the outbound connection to the tunnel edge, then the inner TLS from Anthropic to the proxy, and last routing and IP validation toward the upstream server. If callers get HTTP 500 while cloudflared logs `No ingress rules were defined`, give cloudflared a local target by adding `--url http://localhost:8080` and `network_mode: "service:mcp-proxy"` to its service.

**How should you test?** Use a Managed Agent or the Messages API. A direct `curl https://<proxy>:8080` reports `wrong version number` by design, because TLS runs inside the WebSocket stream and the listener itself is plaintext WebSocket.